Shanthi Francis builds a small assistant on Claude for a bicycle repair shop, and each morning it has forgotten which suppliers it sorted out the day before. She is looking for a hands-on way to learn how to fix that and finds a session at Code w/ Claude 2026 called "Agents that remember."

The session is a workshop, and its description names her problem directly: "Every time you close a session, your agent loses everything it learned." Persistent memory, meaning memory that survives after a session ends, is the answer the workshop offers. Participants wire persistent memory onto a Claude agent during the workshop, so the format is practical work rather than a talk. The session's page on claude.com is https://claude.com/code-with-claude/session/sf-ext-agents-that-remember.